The host of an online pub quiz wants a sidebar showing who is in the room and whose camera is on. Her developer's first Vue attempt shows the names once and never changes.

The Zoom plugin for Claude (anthropics/knowledge-work-plugins) handles this in its Vue 3 example for the Zoom Video SDK. Three client events, `user-added`, `user-removed` and `user-updated`, all trigger one function that reloads a reactive `participants` ref from `getAllUser()`. Here `zmClient` is the initialized client, also stored in the `client` ref.

```typescript
zmClient.on('user-added', updateParticipants);
zmClient.on('user-removed', updateParticipants);
zmClient.on('user-updated', updateParticipants);

const updateParticipants = () => {
  if (client.value) {
    participants.value = client.value.getAllUser();
  }
};
```

The template keys each row by `userId`, prints `displayName`, and reads `bVideoOn` to show Video On or Video Off.

```vue
<div v-for="p in participants" :key="p.userId">
  {{ p.displayName }} - {{ p.bVideoOn ? 'Video On' : 'Video Off' }}
</div>
```